SEP-1319 (created 2025-08-08, status Final) weighed its design against an alternative: maintaining separate, parallel Model Context Protocol (MCP) specifications for each transport, for example one for JSON-RPC and another for gRPC. It rejected that option because it would introduce significant maintenance overhead and risk inconsistencies. The proposal instead separated payload definitions from RPC methods, which it considered the most direct and non-disruptive path to its goals.